**Q: Could a single sign-on token meant for one of our self-hosted Claude Managed Agents deployments be accepted by another? How do I prevent that?**

Give each deployment `audiences` entries that no other deployment lists. A deployment set up this way refuses the tokens of the other deployments.

When the deployments represent different trust levels, such as trusted and untrusted code, two more rules apply in each of them. Give a role only to the callers who are allowed at that trust level, and set no `default_role`. Role assignment deserves this care because every caller with a role can run sessions in every environment of the deployment, with whatever network and files its workers can reach.